**Can a Claude plugin run commands on my laptop, and in which apps?**

*The plugin I'm looking at lists agents and hooks. I use chat mostly, plus Claude Code and Cowork now and then.*

Yes, it can. Agents and hooks are among the parts of a Claude plugin that run code. They can run commands on your computer when Claude Code is running there, and also during Cowork sessions on that computer.

Chat behaves differently: it skips a plugin's agents and hooks. There's one exception. In a conversation with the unified Claude experience, which combines chat and Cowork, agents and hooks aren't skipped. So don't assume that working in chat always leaves them inactive.